Personal Finance in Claude was described as "a first step" in Anthropic's November 5, 2026 announcement. Anthropic said it thinks that for life's bigger money decisions, people are best served by Claude working alongside the licensed professionals and regulated firms they trust. The company said it was exploring how to make that possible in Claude, and it asked to hear from banks, wealth managers, and financial services companies who want to help shape it.